**Email: where to host the research agent**

*Subject: Managed Agents, Mythos and thinking between tool calls*

Hi Tomoko,

You asked where the research agent can run if we build it on Claude's Managed Agents and want interleaved thinking, meaning that Claude can reason about each tool result before choosing its next step. The candidates were a Claude Mythos model and Claude Opus 5.6.

Configuration takes no work. Managed Agents sets adaptive thinking itself, interleaved thinking is a part of adaptive thinking, and so it is always on there.

The platform is the real constraint. Managed Agents appears for this feature on the Claude API, Claude Platform on AWS and Claude Models on Google Cloud (Anthropic managed). On each one, it supports the models that the platform marks as available, rather than beta, in the Messages API. Amazon Bedrock and Amazon Bedrock (bedrock-runtime) show the Messages API only, which rules both out for this design.

For Mythos, that leaves two options:

- The Claude API has Mythos 5.2, Mythos 5.1, Mythos 5 and Mythos Preview.
- Claude Models on Google Cloud (Anthropic managed) has Mythos 5.2, 5.1 and 5, without Preview.

Claude Platform on AWS has no Mythos model for interleaved thinking. If we ran our own loop on the Messages API instead, bedrock-runtime would offer Mythos 5.2 and 5.1, and Amazon Bedrock would offer Mythos 5.1 and 5.

Opus 5.6 works on all three Managed Agents platforms. In the Messages API it is available on those three plus bedrock-runtime, and it's absent from the Amazon Bedrock list. Claude Fable 5.2, Opus 4.6, Sonnet 5.6 and Sonnet 4.6 follow the same pattern.

Best,
Leandro